"Where do I get the token this thing asks for?" wonders Theo, a student adding Zoom calls to a Windows tutoring app for his final project. His code compiles, but he has nothing to log in with.

Zoom Meeting SDK apps authenticate with a JWT (JSON Web Token). The Windows authentication guide in the Zoom plugin, part of Anthropic's knowledge-work-plugins repository, lays out how to obtain one. Theo opens the Zoom Marketplace at https://marketplace.zoom.us/ and creates or selects an app by going to "Develop" → "Build App" → "Meeting SDK". On the "App Credentials" tab he finds two values: the SDK Key, also called the Client ID, and the SDK Secret, also called the Client Secret.

The final step is producing the token itself. The guide offers two routes: Theo can use the built-in JWT generator, or he can create the JWT manually.